Reaching the queue, trusting a webhook and acting for one session are separate jobs in a self-hosted Claude Managed Agents deployment (`config.type: "self_hosted"`), and each has its own credential. For polling one environment's work queue, the worker holds `ANTHROPIC_ENVIRONMENT_KEY`, although a Console-generated key is not usable on Claude Platform on AWS or Claude Models on Google Cloud (Anthropic managed). Session-level actions rely on the per-session work-item `secret`, named `ANTHROPIC_WORK_SECRET` as an environment variable. Checking a webhook's signature takes `ANTHROPIC_WEBHOOK_SIGNING_KEY`, which a setup without webhook-driven wake can skip.